**Three health checks, one script, three counted calls**

If the Python loop below reaches all three regions, three tool calls count toward rate limits, although they share one code execution:

```python
endpoints = ["us-east", "eu-west", "apac"]
for endpoint in endpoints:
    status = await check_health({"endpoint": endpoint})
```

The limits are the ones that regular tool calls face, with no discount for batching. Code of this kind is what Claude writes under programmatic tool calling on the Claude API, which depends on code execution `code_execution_20260120` or later.